**`x-claude-code-*` headers at the gateway**

The `x-claude-code-*` headers are request headers that Claude Code sends on its API calls, for example `x-claude-code-session-id` and `x-claude-code-agent-id`. An LLM gateway may read them for routing, attribution, and tracing, and it doesn't need to forward them to the upstream provider. The developer's gateway credential falls in the same category: the gateway can use it for those purposes without passing it on. This differs from `anthropic-version` and `anthropic-beta`, which should reach the upstream unchanged.